**Problem set: token arithmetic for thinking on Claude Opus 5.5**

Thinking is the reasoning Claude does before answering. It has no rate of its own, so every problem below uses the regular USD prices of Claude Opus 5.5: $4 per million input tokens and $20 per million output tokens.

**Problem 1.** A request has a 2,000-token prompt. The model thinks for 3,000 tokens and answers in 500. Price each part.

*Solution.* The prompt is input: 2,000 × $4 per million = $0.008. Thinking is output: 3,000 × $20 per million = $0.06. The answer is also output: $0.01. The sum is $0.078, and thinking is its largest component.

**Problem 2.** The response displayed a short summary in place of the full reasoning. What does that change?

*Solution.* Nothing changes. Producing the summary is free, and the 3,000 tokens that were actually generated are still charged as output.

**Problem 3.** The user sends a follow-up. How many tokens from the first exchange return as input, and what do they cost uncached?

*Solution.* Claude Opus 5.5 keeps earlier thinking blocks, so the prompt, the thinking and the answer all come back: 2,000 + 3,000 + 500 = 5,500 tokens, or $0.022 at $4 per million. The thinking block counts as 3,000 tokens, its full length, however brief its summary was. That reasoning has now been paid for twice, first as output and then as input.

**Problem 4.** How does prompt caching alter Problem 3?

*Solution.* Earlier turns, with their thinking, are billed at the cache read rate when the cache matches. That rate differs by model, so the figure for Claude Opus 5.5 must be looked up in its pricing.